**Does reporting a finished job break cached input?**

Usually it doesn't: the outcome is appended after everything the prompt cache already holds. Expect a possible loss in two cases, though. If Claude's last response was empty or you omitted it from `messages`, cached content from the previous result on may be invalidated. If the last response stopped at a `compaction` block, the invalidated stretch may begin at the most recent result that the call had before that block. With async tools on the Claude Messages API, the appended outcome is called a late result.